Copying an example written for the Claude API, the developer of a farm-equipment support line gets stuck on one detail. His service runs on Amazon Bedrock (bedrock-runtime), and he cannot tell where the opt-in value belongs. His aim is to condense a farmer's long troubleshooting history while resending the newest exchanges untouched, which is what keep-tail compaction provides.

On bedrock-runtime this feature is in beta and is available through the InvokeModel API. The opt-in value is the beta `compact-2026-09-04`, and on this platform it is sent in the request body. Both calls need it: the compaction request, which carries only the older messages, and the next request, which sends the returned block first and the kept turns after it. The model must be on the bedrock-runtime list, which includes Claude Opus 5.6, Sonnet 5.6 and Haiku 5.5.